# Pairing session: the first request to Claude Sonnet 5.6 fails

**Dana:** I only changed the model. The agent ran on Claude Sonnet 5.5 with this setting, and now the Claude API returns a 400.

```json
{
  "thinking": {"type": "between_tools"},
  "output_config": {"effort": "high"}
}
```

**Rui:** That type is Claude Sonnet 5.5's substitute for `"disabled"`, valid at `high` effort or lower, and no other model accepts it. What does the error say?

**Dana:** It opens with `"thinking.type.between_tools" is not supported for this model.` Then it tells me to use `"thinking.type.adaptive"` and set `"output_config.effort"` to `"low"` to minimize thinking.

**Rui:** The first sentence is what any model other than Claude Sonnet 5.5 returns, and the general fix is to send a type that the model accepts. The continuation is the advice given by models that always think.

**Dana:** Would `"disabled"` get through?

**Rui:** No. An always-thinking model refuses both and names whichever you sent. You'd see this:

```text
"thinking.type.disabled" is not supported for this model. Use "thinking.type.adaptive" and to minimize thinking, set "output_config.effort" to "low".
```

**Dana:** So Claude Sonnet 5.6 thinks regardless. I'm worried about response time.

**Rui:** Thinking can add both latency and cost on that model, so begin at `low` effort. Leave `thinking` out and send this:

```json
{"output_config": {"effort": "low"}}
```

**Dana:** It runs now, but some `thinking` blocks between tool calls are blank.

**Rui:** Those are progress updates, the notes Claude writes as it works. Claude Sonnet 5.6 hides any update longer than a sentence or two by default and returns an empty block. Set the display value to show them if your interface needs the text.